**Annotated Python helper: mapping a returned enum value back to its canonical form**

Applications that call Claude 5.5 or earlier models (Claude Mythos Preview included) with structured outputs, the schema-constrained output feature of the Claude API, need a tolerant way to read enum fields. Take this schema:

```json
{
  "type": "string",
  "enum": ["Conversation Topic 1", "Conversation Topic 2", "Conversation topic 3"]
}
```

A model such as Claude Sonnet 5.5 might answer `"Conversation Topic 3"`. The T is uppercase, so that exact string is not among the allowed values, yet the response finishes normally and its `stop_reason` gives no hint. The helper below absorbs the difference:

```python
ALLOWED = ["Conversation Topic 1", "Conversation Topic 2", "Conversation topic 3"]
CANONICAL = {value.lower(): value for value in ALLOWED}
assert len(CANONICAL) == len(ALLOWED)

def canonical(returned: str) -> str:
    return CANONICAL[returned.lower()]
```

*The lowercase keys* make the comparison case-insensitive. The drift typically shows up in the first letter of a word that comes after a space, but lowering the whole string needs no assumption about position.

*The assertion* rejects an enum whose values differ only in capitalization. Such values should be kept out of schemas, and here they would collapse into one dictionary key.

*Where to call it.* String `const` values are affected in the same way as string `enum` values, and the mismatch occurs in JSON outputs and in strict tool use (`strict: true`) alike. Tool arguments go through the helper too.

*What it leaves uncovered.* Two more problems arrive without an error on these models: a skipped optional property, and an empty or invalid value where `"$ref": "#"` sits outside `$defs` and `definitions`. Branching on `schema_enforcement_failed` catches none of them, because Claude 5.5 and earlier models do not return that stop reason.